On Opus 4.8, Sonnet 5, Fable 5, Mythos 5 and newer models, Claude Code stopped offering its todo and task-tracking tools with version 2.1.233, released on August 14, 2026. The tools withdrawn were TodoWrite along with TaskCreate, TaskGet, TaskUpdate and TaskList. Restoring them takes one variable, `CLAUDE_CODE_ENABLE_TODO_TOOLS`, given the value `1`:

```
CLAUDE_CODE_ENABLE_TODO_TOOLS=1
```